**Decision guide: model selection after Claude Code 2.1.284**

Version 2.1.284 of Claude Code, Anthropic's agentic coding tool, affected which model answers in four situations.

**If you rely on the default Sonnet model on the Anthropic API,** this release made it Claude Sonnet 5.5, model ID `claude-sonnet-5-5`. The changelog lists 1M context and $2/$10 per Mtok (million tokens), with cache reads at $0.20/Mtok. That cache read price belongs to Sonnet 5.5, since the figure differs by model. Version 2.1.354 later made Claude Sonnet 5.6 the default Sonnet model on most plans and providers.

**If you pin an Opus model** with `ANTHROPIC_DEFAULT_OPUS_MODEL` or `modelOverrides`, do not expect the pin to decide safety-related model switches on the Anthropic API. There the API chooses the model to switch to for each kind of flag.

**If you want Claude Tag to follow new releases,** choose a model family such as "Opus (latest)". Claude Tag, where members @mention Claude in Slack, gained these choices for a thread, a channel default or your DM, and the choice follows the newest model in the family. The same release had Claude post its private sign-in notice at every @mention from someone who hasn't connected their Claude account, not only the first.

**If you limit models with a managed policy on the Claude apps gateway,** read the gateway's startup output. It warns when `availableModels` is empty. It also warns when that list omits the model Claude Code starts on and the policy sets neither `model` nor `enforceAvailableModels`.